Rafael, a technical writer, is archiving his company's old onboarding guides. One guide contains sample code borrowed from the examples of the Anthropic TypeScript SDK, and the sample names the model claude-2. The guide has no date, and he wants to work out roughly when the snippet was copied.

The SDK's release history gives him a starting point. Version 0.5.4 of anthropic-sdk-typescript, released on 2023-07-11, changed its API examples to reference claude-2. A snippet that was copied unchanged from those examples and names claude-2 therefore comes from version 0.5.4 or a later one, so Rafael can label the guide as no older than 11 July 2023. The same release also added client support for passing a custom `fetch` function, which gives him a second clue if the guide uses one.